**Ruby newbie here. `programs.efs` is `nil` on a customer's profile. Should I page someone?**

First ask whether your platform removed that customer's Enterprise Frontier Safeguards (EFS) eligibility mark. If you did, the empty value is expected. If you didn't, follow the "A customer has no status" procedure. The empty value appears as `nil` in Ruby, `None` in Python and Rust, `Optional.empty()` in Java, and `null` elsewhere.

The same question settles a related case: when a feature you rely on is `inactive` and you didn't remove the mark, ask your Anthropic account team. One exception applies to that `inactive` case. For a customer who gets zero data retention (ZDR) instead of EFS, follow the rules for stopping ZDR.